**Help, the migration log is gone! A Kubernetes upgrade of self-hosted Claude Managed Agents failed, and by the time I looked there was nothing to read. Can I still find out why?**

Yes. The log can disappear when the migration's Job stops retrying, but you can produce it again. Rerun `helm upgrade`, which is fine because the migration is safe to repeat, and read the log while Helm waits:

```bash
server=$(kubectl -n cma-server get deployment -l anthropic.com/role=server -o jsonpath='{.items[*].metadata.name}')
kubectl -n cma-server logs job/$server-migrate
```

If the upgrade hung or timed out, check the Job's status before rerunning, since the Job keeps going after Helm times out and a new attempt restarts any unfinished index build. For future upgrades and rollbacks, read the migration log while `helm upgrade` is still waiting.